Reading raw events is a slow way to see what an agent is doing during local development with Claude Managed Agents. One extra line after session creation gives a clickable alternative: a `print` in Python (or `console.log` in TypeScript) that outputs the link to the session's live trace in the Console. The workspace segment takes the ID of the workspace that owns the API key, and `default` works only for the organization's Default workspace.

```python
session = client.beta.sessions.create(
    agent=AGENT_ID,
    environment_id=ENVIRONMENT_ID,
)
print(f"https://platform.claude.com/workspaces/{WORKSPACE}/agents/sessions/{session.id}")
```